# `app.callServerTool`

`app.callServerTool` lets an MCP App's UI call a server tool through the host. It is a method on `App`, the JavaScript browser client of the MCP Apps SDK (1.x), and an MCP App is interactive UI that an MCP server renders inside a Claude conversation. The method takes the tool's `name` and `arguments`. The quickstart's **Roll again** button calls `roll_dice` with `lastArgs`, saved by the `ontoolinput` handler, and passes the returned result to its drawing function `show`.

```js
const $ = (id) => document.getElementById(id);
app.ontoolinput = ({ arguments: args }) => { if (args) lastArgs = { ...lastArgs, ...args }; };
$("again").onclick = async () => show(await app.callServerTool({ name: "roll_dice", arguments: lastArgs }));
```